Elena, a data analyst at a wind farm operator, has a custom tool that returns long turbine logs as text. Claude Code saves the big results to a file, and she has been chopping the logs into small pieces to keep them in the conversation.

The Python Agent SDK offers a per-tool setting instead. The `maxResultSizeChars` field of `ToolAnnotations`, an `int` that defaults to `None`, sets the number of characters up to which Claude Code keeps that tool's text result inline rather than saving it to a file. The ceiling is 500,000.

```python
from claude_agent_sdk import tool, ToolAnnotations


@tool(
    "turbine_log",
    "Return a turbine's log",
    {"turbine": str},
    annotations=ToolAnnotations(maxResultSizeChars=300000),
)
async def turbine_log(args):
    return {"content": [{"type": "text", "text": f"Log for {args['turbine']}"}]}
```

Results that contain images aren't affected. The typed field requires SDK 0.2.140 or later; versions 0.1.55 through 0.2.139 accept it as a keyword argument.